The `events` argument of `$client->beta->sessions->events->send()` is a list, and Anthropic's PHP SDK accepts two forms in it: plain arrays and typed params objects. That lets one method carry different kinds of input to a Claude Managed Agents session. A user message can be written as an array, while a tool confirmation, the answer to a tool call paused for approval, can be built with `::with()`. The `::with()` form below needs PHP SDK 1.0.0 or later.

```php
use Anthropic\Beta\Sessions\Events\ManagedAgentsUserToolConfirmationEventParams;

$client->beta->sessions->events->send($session->id, events: [
    ['type' => 'user.message', 'content' => [['type' => 'text', 'text' => 'Review the auth module']]],
]);

$client->beta->sessions->events->send($session->id, events: [
    ManagedAgentsUserToolConfirmationEventParams::with(result: 'deny', toolUseID: $event->id),
]);
```